**Decision guide: shaping a Claude Code self-hosted runner fleet**

Claude Code self-hosted environments, available in public beta on Team and Enterprise plans, leave several fleet decisions to the operator who deploys the runners that execute cloud sessions.

**On-demand runners or a fixed fleet?** Prefer on-demand runners that start on a different host from the orchestrator launching them. The reason is the environment secret, a credential that can register runners and pick up any session queued on the environment. With that layout it stays on the orchestrator host, away from hosts that run sessions. If you choose a fixed fleet, regard the environment-secret file as readable by every session, and plan to rotate the secret whenever you suspect a session was compromised.

**One session per container, or several?** For production hardening, choose one. Pass `--capacity 1`, leave `--drain-grace-sec` at its default of `0`, and run the process in a fresh container or VM that is destroyed on exit. A capacity above one or a positive drain grace lets a single container serve several sessions belonging to the same locked owner.

**Keep the disk across restarts?** No, unless you are deliberately using the pre-warmed checkout setup. Even then, a filesystem must never be reused across owners.

**Dedicate a host to one account?** The `--lock-to-account` flag suits this need, because it limits which account's sessions that host executes. Don't choose it as a way to restrict access to the environment, since it leaves unchanged who can dispatch sessions there.